**We pinned a proxy for Claude Desktop on 3P on our Macs and Windows PCs and allowed the update hosts there. Is that enough for app updates?**

No, updates on macOS and Windows use two paths. The app contacts the update hosts through the app proxy, which is the proxy from `egressProxyUrl` or `egressProxyPacUrl` if set and the OS proxy otherwise. The platform's updater follows the OS proxy settings, whatever you pinned. Allow the update hosts on both paths so that the check and the download can succeed. To keep updates off a direct path, either set the OS proxy on the device or distribute updates yourself with the managed configuration key `disableAutoUpdates`.